**One customer-facing container for two kinds of offering**

A company on Amazon Bedrock that adds a promptable offering next to its non-promptable one can keep both in the same separate account it uses for end customers, meaning its own customers who receive Enterprise Frontier Safeguards (EFS). On Claude Models on Google Cloud (Google managed), one separate project can likewise carry both. Outside those two cases, the shared container is the external organization, which must stay distinct from the company's internal organization whichever kind of offering it serves.